The process-letter skill, from the Investment Banking plugin in Anthropic's anthropics/financial-services repository, notes that process letters "set the tone for the entire deal" and should therefore be clear, professional and organized. It also instructs Claude to always include the evaluation criteria in these sell-side M&A letters. The reason it gives is that buyers want to know how they will be judged.